**Getting a summary of a document you can't open**

You may ask Claude in a Slack channel about a file your own account is locked out of and still receive a summary. That happens when a connector on the channel has access to the file. Such connectors, attached by an admin and shared by everyone in the channel, are Claude Tag connectors. Personal connectors from your claude.ai account differ, since they reach only what you can reach.